Access sources for the Security posture page in claude.ai are ranked. First come **Owner**, **Primary owner**, or a custom role with **Owner access**; next is the custom role setting **Can manage**; last is **Can view**. If more than one fits a member, the first in that order applies. A member whose roles supply none of them cannot see the page. Whichever source applies, the role must be held in the organization itself, not in its parent organization.